Self-hosting, running on Warp's infrastructure, or combining the two are the deployment choices open to customers of Warp's cloud agent orchestration platform. Once an agent session is active, a teammate can join it, watch the agent's actions and redirect them, though only with the right permissions. The platform offering these options is named Oz.